The Warp team, which builds self-improving agents on the Claude Platform, warns against conflating skills with memory. Skills, in its description, are procedural and stable: they cover "how to do X," are run-agnostic, and are changed deliberately. Memory works differently, because the agent writes it automatically at inference time and it never stops changing.